The quality probe in a Claude cost-reduction plan measures the ceiling that the cost walk leaves untested. By construction, the walk over model × effort cells never runs the expensive corner. The probe is one cell: either the top-right cell (top tier at high effort) or the frontier tier above the grid at low effort. It runs outside the cost walk, is marked in the plan as a quality reference, and can be skipped when the budget is tight.